Rafael's inventory MCP server has only ever run on his own machine, and now staff at three bakery branches need to reach it over the network.

The v1 Node/TypeScript guide in Anthropic's mcp-builder skill, meant for projects already on v1 of `@modelcontextprotocol/sdk`, recommends streamable HTTP for remote servers. Its example uses Express with `express.json()` and a POST `/mcp` route. Each request gets a new `StreamableHTTPServerTransport` with `sessionIdGenerator: undefined` and `enableJsonResponse: true`; the guide notes this is stateless and prevents request ID collisions. The handler arranges for the transport to close when the response closes, then connects the server and hands over the request.

```typescript
import { StreamableHTTPServerTransport } from "@modelcontextprotocol/sdk/server/streamableHttp.js";
import express from "express";

const app = express();
app.use(express.json());

app.post('/mcp', async (req, res) => {
  const transport = new StreamableHTTPServerTransport({
    sessionIdGenerator: undefined,
    enableJsonResponse: true
  });
  res.on('close', () => transport.close());
  await server.connect(transport);
  await transport.handleRequest(req, res, req.body);
});
```